One clinical professor, Henrik, oversees both a consumer clinic and a housing clinic. He teaches them differently and wonders whether a single setup must cover both, and how much of his afternoon the work will take. The legal-clinic plugin in Anthropic's claude-for-legal repository allows multiple supervisor guides, one per practice area. A supervisor guide is the file that configures how the student-facing skills behave for that area, so Henrik writes one for consumer and another for housing by running the command once for each:

```
/legal-clinic:build-guide
```

The skill is meant to help a supervisor author a guide in 5-10 minutes per practice area. When his approach to the housing clinic changes next semester, he re-runs `/legal-clinic:build-guide` to revise that guide.